**When new Bundle instructions take effect in Claude Tag**

A running Claude Tag session keeps the instructions it began with, even after they are edited on its Bundle (the object attached to a Slack channel or workspace). Only sessions started later pick up the new text. The same request can rename the Bundle or change its description, and fields it omits stay untouched. To empty `instructions` or `description`, the caller sends an empty string or null:

```
POST /v1/organizations/claude_tag/bundles/{bundle_id}

{"instructions": ""}
```

This call is the beta API's Update Bundle endpoint.